**Three claims and one issuer: how Anthropic reads a SPIRE token**

In Workload Identity Federation, a workload trades an identity token for a Claude API access token. With SPIRE, the reference implementation of SPIFFE, the identity token is a JWT-SVID, an ordinary signed JWT. Three of its claims are checked when verifying a setup.

| Claim | Expected value |
|---|---|
| `iss` | The OIDC Discovery Provider URL registered as the federation issuer |
| `sub` | The workload's SPIFFE ID |
| `aud` | Contains `https://api.anthropic.com` |

The `iss` claim ties a token to a trust domain. The OIDC Discovery Provider is the SPIRE helper that publishes a trust domain's JWT signing keys, and every trust domain has its own keys and its own provider. An organization running several trust domains therefore registers each as a separate federation issuer. A federation rule is bound to the issuer that owns the SPIFFE IDs it matches, so a rule for `spiffe://prod.example.com/...` identities names the issuer registered for `prod.example.com`.

SPIRE fills `iss` from the `jwt_issuer` server setting. If the registered issuer is `https://oidc-discovery.prod.example.com` and `jwt_issuer` holds a different URL, the two disagree. That mismatch is the most common SPIRE-side reason for a failed exchange.

The two outcomes look quite different. A successful exchange returns an `access_token` that starts with `sk-ant-oat01-`. A failed one can return a `401` `authentication_error` whose message is only `Authentication failed`. This response is opaque and does not name the cause. The deny reason is shown on the authentication history page of the Claude Console, at `platform.claude.com/keys/workload-identity?tab=history`.